**Admin Activity audit logs: encryption keys and Safety Case responses**

Admin Activity is one of two audit log types used by Claude Models on Google Cloud (Anthropic managed); the other is Data Access. Admin Activity logs record the encryption key routes under `/v1/organizations/external_keys`, read routes included, and the Safety Case route `POST /v1/compliance/review/cases/{id}/respond`. Memory store, deployment, Dreams and usage report routes are not recorded there. They use Data Access, as do the compliance read routes.